`github` and `git-subdir` are remote source types for a plugin entry in a Claude Code `marketplace.json` file. Claude Code first fetches these sources, and any other remote source, when the plugin is installed. An entry might use this `source` value:

```json
{ "source": "github", "repo": "your-org/my-first-plugin" }
```

If the `repo` value is wrong, or the `path` of a `git-subdir` source is wrong, `claude plugin validate` doesn't report it. The problem appears at install.